A restaurant-reservation voice bot went down one evening, and its developer searched the team's inboxes for a warning from Anthropic. A month earlier, disabling the encryption key had produced an email. This time there was nothing.

The two events are handled differently on Claude Platform. The workspace uses a customer-managed key (CMEK), a key in the company's own key management service that Anthropic encrypts data with. Enterprise Frontier Safeguards (beta) is one route to it. Revoking or disabling a CMEK usually leads to an email, but nobody is told when the key management service simply can't be reached.

Detection falls to the developer. After up to an hour of possibly successful requests, Messages API calls return a 503 error with the code `cmek_key_unreachable`, so he can raise his own alert on that code. To end the outage, he restores access to the key management service.